With `server.shutdown_delay` (`CMA_SERVER__SHUTDOWN_DELAY`) above zero, a self-hosted Claude Managed Agents server continues serving for that long once it receives a stop signal. Throughout the delay, its readiness probe answers `not_ready`. The default is `0s`, and the largest accepted value is `5m`. This settings file entry asks for 30 seconds:

```yaml
server:
  shutdown_delay: 30s
```